**Claude voice mode troubleshooting: choppy or cut-out responses**

Claude voice mode, a beta feature for spoken conversations with Claude, works best on a stable internet connection. If its voice responses sound choppy or cut out, the user should check that connection, close other apps that might be using significant system resources, and make sure the device has enough battery. Battery matters because voice processing uses more power than text.